**Q: Can I read what Claude has stored about me and fix the parts it got wrong? (Legacy memory.)**

Yes, through the Manage memory modal, which displays everything Claude remembers about you. In Claude's legacy memory experience, still used by a small number of Team and Enterprise organizations, open Settings > Your Claude and select "Manage" next to Your memory. In the older Settings layout, go to Settings > Capabilities and click "View and manage memory."

From there you can ask Claude to edit the existing summary or tell it what you want it to remember. To add custom instructions to Claude's memory, click the pencil icon in the lower left corner of the summary.